Choosing `BetaManagedAgentsPermissionPolicy::auto()` in the Anthropic Rust SDK places a duty on the application. Under the `auto` permission policy of Claude Managed Agents (beta), a tool call can pause until it is approved, so the loop that reads the session's event stream has to answer paused calls. The decision can come from a person or from the application's own rule. When nobody is watching the run, deny the call; never allow every paused call.

```rust
let defaults = BetaManagedAgentsAgentToolsetDefaultConfigParams::new()
    .permission_policy(BetaManagedAgentsPermissionPolicy::auto());
```